**Q: What's listening on port 4010 when I run the anthropic-sdk-rust tests?**

That is the mock API server. The repository's CLAUDE.md explains that where `./scripts/mock` exists, `./scripts/test` starts a mock API server on port 4010. It skips that step if one is already up or if `TEST_API_BASE_URL` is set. The mock server needs Node.

You can also run the mock server on its own with `./scripts/mock`. It serves `scripts/mock-spec.json.gz` unless you pass it a spec path or URL, and the `--daemon` flag runs it in the background:

```
./scripts/mock --daemon
```